**Outbound, simulated and inbound: three kinds of conversation with the Speko plugin**

Speko is a voice AI platform for voice agents that make and take phone calls. Its plugin listing in the Claude marketplace describes three situations in which a conversation takes place, and they differ in whether a real phone is involved and in what they require.

| | Outbound call | Simulated conversation | Inbound call |
|---|---|---|---|
| What happens | Claude places a call at the user's request | Claude tests a voice agent | A voice agent answers a caller |
| Phone involved | Yes, a number on the user's Speko account | None, since no phone rings | Yes, a number Claude can buy through the plugin |
| Stated detail | Transcript and recording come back | Paired with building agents | A short business declaration precedes the purchase |

An outbound call begins with a request such as "Call this number and ask if they are open on Sunday." With Speko connected, Claude dials from the account's number and returns with a written transcript plus the recording.

The simulated conversation serves people who are building an agent. Claude can construct the agent through the plugin and test it without a call reaching anyone.

Inbound service reverses the direction of the first case. After the short business declaration, Claude can purchase a number so that the agent receives calls.

For evaluating agents, the plugin also lists tools under `agents.evals`. These include `create`, `update`, `delete`, `list`, `generate` and `run`, along with `runs.list`, `runs.suggest_fix`, `suggest_prompt_fix`, `trends.get` and `character.set`.